A `Variant` in the hillclimb/v2 `state.json` schema is one version under comparison in an eval report. Only `id` is required, with values like `"baseline"` or `"v1"`. Optional fields include `label`, `description`, `target` and `change_rationale`, the last being markdown that renders above the variant's diffs.

```ts
{
  id:      string,
  label?:  string,
  description?: string,
  target?: "system_prompt" | "skill" | "tools" | "code",
  change_rationale?: string,
}
```